To learn which town to look up, a picnic catering service runs its own place-name matcher over the customer's question, even though it already offers Claude a weather function.

The matcher is unnecessary, because a Claude Messages API response delivers the tool call as a content block with four fields. `type` is `"tool_use"`, `id` identifies the call, `name` says which tool to run, and `input` holds the arguments.

```json
{
  "type": "tool_use",
  "id": "toolu_01T1x1fJ34qAmk2tNTrN7Up6",
  "name": "get_weather",
  "input": { "city": "San Francisco" }
}
```

This block came from `claude-opus-5-6` in answer to "What should I pack for Lands End today?". The `get_weather` tool declares `city` as a required string property, and `input` supplies it. The catering backend finds the block in the response's `content`, picks the function by `name`, passes it the values in `input`, and keeps `id` for the result.